At a real estate firm, a developer and an analyst want the same design tool for different reasons. The developer wants the firm's own software to produce a presentation without anyone clicking through an editor. The analyst does her market research in conversation with Claude and wants to finish the visuals there.

Gamma, an AI content creation platform available on the Claude Marketplace, can be put into workflows in two ways, one for each of them. The first is the Gamma API, a programming interface that generates content programmatically, which suits the developer's automated job. The second is the Gamma connector, which lets a user create directly from Claude. With the connector, the analyst can research, analyze and design without switching tools. The choice depends on whether code or a person working in Claude starts the request.